Granting access to a host in Claude Tag can, oddly, shrink what Claude may do there. Picture an Anthropic-hosted environment whose network access setting already lets Claude send `POST` requests to `example.com`. An administrator adds a Bundle rule permitting that host and leaves `methods` out, so the rule covers only `GET`, `HEAD` and `OPTIONS`. From then on the `POST` is refused, unless another permitting rule or a credential matches it. The rule responsible is an allow entry, the domain entry with action `{"type": "allow"}` in the beta Claude Tag API for Claude Enterprise organizations.